**Curl example for denying a spend limit increase request in the Claude API?**

This call uses the Deny Spend Limit Increase Request endpoint, with the request's ID and your API key in environment variables:

```bash
curl https://api.anthropic.com/v1/organizations/spend_limit_increase_requests/$SPEND_LIMIT_INCREASE_REQUEST_ID/deny \
    -H 'Content-Type: application/json' \
    -H 'anthropic-version: 2026-10-21' \
    -H "Authorization: Bearer $ANTHROPIC_API_KEY" \
    -d '{}'
```

Set `SPEND_LIMIT_INCREASE_REQUEST_ID` to the ID of the pending request. The key in `ANTHROPIC_API_KEY` is sent as a bearer token in the `Authorization` header. The `anthropic-version` header, here `2026-10-21`, is optional for this endpoint. The body is the empty JSON object `{}`, which means that Anthropic emails the requester about the denial, because `suppress_notification` is not set.